**Fallback targets for the Claude Fable models**

*We run Claude Fable 5.2 in one service and Fable 5.1 in another. Can both use the same backup models when a request gets refused?*

Partly. Permitted fallback models are the ones that can appear in a `fallbacks` list or receive a retry that redeems fallback credit. For Claude Fable 5.2 there are three: `claude-fable-5-1`, `claude-opus-5` and `claude-opus-4-8`. Claude Fable 5.1 has two, `claude-opus-5` and `claude-opus-4-8`, and Claude Fable 5 has that same pair. A shared configuration built from the two Opus models is therefore valid for all three Fable versions, while `claude-fable-5-1` is an option only when the request was made to Claude Fable 5.2.